**Code that is reachable by default but never used**

Some code can be reached under a program's default configuration even though the default functionality never makes use of it. Closing that code off is the job of one stage, which delivers the changes as patch files along with a regression suite for testing them. In the Claude Security plugin for Claude Code, this stage of the attack surface analysis is named default attack surface reduction.